**Host is allowlisted and the settings change is applied, yet none of my agents picked up new tools. Isn't allowlisting enough in self-hosted Claude Managed Agents?**

Allowlisting only permits your self-hosted server to connect to that host. The agent still has to be given the Model Context Protocol (MCP) server, and the MCP connector does that job: use it to add the MCP server's URL to the agent you want equipped. You've done things in the right order, since the host must be in `mcp.allowed_hostnames` with the change applied before the agent is saved.

Mind the scheme when entering the URL. HTTPS is mandatory, with a single exception for a host that is a loopback address.